**The deal-tracker skill: purpose and structure**

Anthropic's GitHub repository anthropics/financial-services contains an investment-banking plugin, and one of that plugin's skills is deal-tracker. The skill is a set of written instructions for Claude, stored at `plugins/vertical-plugins/investment-banking/skills/deal-tracker/SKILL.md`. Its job is to follow several live deals at once, recording their milestones, deadlines, action items and status updates. It also maintains a view of the whole deal pipeline and brings upcoming deadlines and overdue items to the surface.

The skill's description names three situations for using it: managing a book of business, tracking process milestones, and preparing for weekly deal reviews. Six phrases trigger it: "deal tracker", "deal status", "where are we on", "process update", "deal pipeline" and "weekly deal review". The plugin's README also lists a `/deal-tracker` command, described as "Track live deals, milestones, and action items".

Five steps make up the workflow. Deal Setup comes first and records the basic facts of each deal. Milestone Tracking follows, then Action Items, then the Weekly Deal Review, and finally Output.

That last step produces an Excel workbook in four parts. A pipeline overview holds all deals, one row each. Milestone tracker tabs are kept per deal. An action item master list and a weekly review summary complete the workbook. The skill treats one further deliverable as optional: a Markdown summary for distribution by email or Slack.